A person who wants Claude Desktop to leave the configuration that their organization manages in the Enterprise Admin Console can do so from inside the app. This is the user's own action, distinct from an administrator removing them from the organization. In a Claude Desktop 3P deployment, the user opens the account menu and chooses **Log out**.